**Q: We've got an old codebase to move off and some new hires arriving. Can either of those tell us whether agentic coding is helping?**

Both match measures named in Anthropic's guide "Scaling agentic coding across your organization." The first is migration acceleration, which the guide describes as reduced time to migrate off legacy codebases onto modern systems. The second is onboarding speed, which looks at new hires' time to productivity. For your legacy move, the thing to watch is how long the migration onto a modern system takes. For your new engineers, it is how long they need to become productive. The guide includes both among the six ways teams quantify agentic coding's impact beyond counting lines of code.